**`output_tokens` is higher than visible text plus `thinking_tokens` seems to explain. Are progress updates the gap?**

*Claude Fable 5, tool-heavy agent.*

They can contribute to it. On Claude Fable 5 and other models supporting progress updates (beta, Claude API), Claude writes a note before a tool call, and the `thinking` block you receive holds only a summary of that note. The summary is normally a sentence or two, though its length isn't something to rely on.

Usage follows the original note. Its full length counts toward `usage.output_tokens`, and none of it is included in `thinking_tokens`, even though the block type is `thinking`. The unseen part isn't lost: when you send the block back in a later request, Claude gets the complete note.